During review of a TypeScript ES module (ESM) that loads a file for a Claude API request, one pattern deserves an automatic rejection. It builds a path from a variable that ES modules leave undefined, so the program throws `ReferenceError: __dirname is not defined` when it runs. The pattern is `path.join(__dirname, ...)`. Replacing `__dirname` with `__filename` does not help, since that name is undefined in ES modules too.